**`FederationIssuerPollStatus`**

`FederationIssuerPollStatus` is a Claude API object that reports the status of automatic JWKS polling for a federation issuer. JWKS polling is the process in which Anthropic periodically fetches the issuer's signing keys in the background. The object's fields summarize the most recent of those fetches, which makes it possible to monitor the health of the JWKS endpoint. It is documented with the Federation Issuers endpoints under `/v1/organizations/federation_issuers`.